**Signing in once to a protected remote MCP server**

Someone who has already signed in to a remote MCP server from a browser session may want to reuse that login when switching to a terminal. Remote MCP servers usually require authorization, so the situation is common. The MCP Inspector covers it by sharing the resulting tokens on disk among its web, CLI and TUI clients. Every one of those clients can run the complete OAuth flow, and whichever runs it first produces a login that the others can use.